**Block, Databricks and codename goose**

Block is the company behind Square, Cash App, Afterpay and other financial services. Anthropic's case study on Block describes an internal system built from three parts. The Databricks Data Intelligence Platform holds and processes the company's data. Codename goose is Block's open source AI agent. Claude, accessed on Databricks, serves as the default model for goose's internal deployment. Together they let employees in every role interconnect internal tools and systems, analyze complex data, create SQL queries without technical knowledge and automate workflows.

Databricks came first. Bradley Axen, Block's Principal Data and Machine Learning Engineer, said, "We've worked with Databricks for years as our primary data engineering platform, using their Spark capabilities for our data processing needs." Block later saw an opportunity to pair those capabilities with large language models (LLMs) and its own technology, so that data would be accessible regardless of an employee's technical background.

The agent had modest origins. Block built goose as an AI coding assistant, which Axen described as a simple tool and a basic feedback loop meant to help his team write better code. The company quickly concluded that it could do far more than software development. By the time of the case study, Axen said goose wrote 90% of his lines of code, partly because he wants to use what he builds and partly because the tool had become that effective.

Axen called the combined arrangement "a complete workflow loop." The LLM runs through a Databricks endpoint and connects to goose, and goose can then call back to Databricks to reach Block's databases and datasets.